The Claude for Financial Advisors repository, anthropics/claude-for-financial-advisors on GitHub, is made up entirely of Markdown and JSON. Its contributing guide states this directly: "Everything in this repo is Markdown and JSON." Markdown files include the skills in `skills/<skill-name>/SKILL.md` and the agents in `agents/<name>.md`, while JSON files include `.mcp.json`, where connectors are declared, and `.claude-plugin/plugin.json`.